An equity research associate begins each morning with a dozen browser tabs open: one for filings, one for transcripts, one for peer financials, and a spreadsheet to paste everything into. She wants a single place to ask her questions and get the data back.

Claude for Financial Services is Anthropic's solution for this kind of work. It includes Claude Enterprise together with specialized capabilities for financial analysis, and it gives financial professionals direct access to essential data sources through one unified interface. People use it to analyze markets, conduct research and make investment decisions. The associate can do her research there, provided her firm has the product and valid licenses for the data providers it wants to connect. One limit applies to everything she does with it: Claude for Financial Services is built for research and analysis, not investment advice.